**Skill approval in Claude Code 2.1.19**

Skill approval in Claude Code changed with version 2.1.19, released January 23, 2026. From that release, a skill was allowed without requiring approval, provided that it had no additional permissions or hooks. The change was limited to skills of that kind, so it did not extend to a skill that carried extra permissions or hooks.